An IT administrator at a language school hears about choppy online lessons only after they end. He wants something that watches call health during class and raises a warning.

Scenario 4 of the Zoom plugin's Meeting SDK Linux guide, the Monitoring & Quality Bot, monitors meeting quality metrics and alerts on issues. The plugin is a partner-built one in the anthropics/knowledge-work-plugins repository. The bot gets the meeting info object and polls it, meaning it rereads the statistics on a timer:

```cpp
auto* meeting_info = meeting_service->GetMeetingInfo();

gboolean check_quality(gpointer data) {
    // read audio and video statistics, alert on problems
    return TRUE;  // Continue polling
}

g_timeout_add_seconds(10, check_quality, nullptr);
```

The timer is a GLib timeout. `g_timeout_add_seconds` schedules `check_quality` every 10 seconds, with `nullptr` as the last argument. The callback ends by returning `TRUE`, which keeps the polling going.